**Q: If I never set anything in a toolset's defaults in Anthropic's beta Managed Agents API, the tools are on, right?**

Yes. The object that holds a toolset's defaults is `BetaManagedAgentsAgentToolsetDefaultConfigParams`, the default configuration for all tools in a toolset. Its `enabled` field controls whether tools are enabled and available to Claude by default, and it defaults to true if not specified. The field is an optional boolean that also accepts null.

The object has one other field, `permission_policy`, which is optional too and sets the default permission policy for the tools. To make a toolset's tools unavailable by default, you would set `enabled` to false in that object:

```json
{"enabled": false}
```